When someone signs in to an Office agent with a Claude account, each turn's trace at the custom OpenTelemetry collector says who they are. Their address appears as `user.email` and their Claude account UUID as `user.account_uuid`. A SHA-256 hash of the email, mod 30, gives the deterministic `user.bucket`. The organization's UUID, subscription tier and type arrive as `organization.id`, `org.rate_limit_tier` and `org.type`. Bedrock, Vertex AI and gateway deployments send none of them. Look for these fields on the root span, `agent.query`.